**Does counting tokens fall under zero data retention?**

*To count tokens I have to send Claude Platform the whole prompt. Is that call eligible for zero data retention, no strings attached?*

It is eligible, with one condition. Token counting, which estimates the input tokens in a message before you send the actual request, is eligible for zero data retention (ZDR), but restrictions apply to Covered Models. So the answer can depend on which model you name in the counting request.

The eligibility applies to the `/v1/messages/count_tokens` endpoint. Before assuming ZDR holds for a particular call, find out whether the model you pass is one of the Covered Models and what restrictions come with it.